**Getting chat messages into a running TypeScript Agent SDK session**

A chat interface produces messages whenever its user types, while a streaming-input session in the TypeScript Claude Agent SDK reads messages from an async generator given to `query()` as `prompt`. A queue in your application code joins the two. It needs a way to add each message the user sends, a way to signal that the user closed the chat, and a generator that hands queued messages to Claude. The pattern names these parts `pushMessage()`, `closeInput()` and `userMessages()`, with these signatures:

```typescript
function pushMessage(text: string): void
function closeInput(): void
async function* userMessages(): AsyncGenerator<SDKUserMessage>
```

The input handler calls the first two, and `query()` receives the third.